A record label's developer is building a tool with two tabs. One downloads the files of existing Claude add-ons, and the other checks a Git repository of add-ons before anyone connects it. Which permission covers both?

In the Plugins API for Claude Enterprise, three scopes can call every `GET` endpoint, archive downloads included: `read:plugins`, `read:org_audit` and `read:compliance_org_data`. The third works only while the Compliance API is on. Any of them serves the download tab.

The repository check is marketplace validation (`POST /v1/organizations/plugin_marketplaces/validate_repository`), a marketplace being a container of plugins. Among those three read scopes, `read:plugins` alone allows it, so that scope on an Enterprise Admin API key fits the whole tool.

Claude Console organizations and organizations with HIPAA readiness enabled have no access to this API.